**Glossary: the data handling labels on Claude's web fetch tool**

Web fetch is the Claude Platform tool that retrieves the full content of specified webpages and PDF documents. Its data handling terms use several labels, listed here with what each one means for this tool.

**Applicable endpoint.** The terms below are stated for `/v1/messages`, the Messages API endpoint, when the request contains the `web_fetch` tool.

**Zero data retention (ZDR).** The tool's status is "Eligible". That status carries two qualifications, described in the next entries.

**Covered Models.** Restrictions on the tool's ZDR eligibility apply to models in this category, so "Eligible" should never be quoted without that condition.

**Dynamic filtering.** Claude writes and runs code that trims fetched content before it enters the context window. The feature is available with Claude 4.6 and later models and Claude Mythos Preview.

**Legacy ZDR and EFS ZDR.** These are the two ZDR arrangements that the tool version affects. Since `web_fetch_20260209` and its successors, among them `web_fetch_20260309` and `web_fetch_20260318`, use dynamic filtering, they are by default ineligible for both. The basic version, `web_fetch_20250910`, falls outside that default exclusion.

**`allowed_callers`.** Setting `"allowed_callers": ["direct"]` on the tool switches dynamic filtering off.

**HIPAA.** The status is "Not eligible". HIPAA and ZDR are separate columns with separate answers: a favorable ZDR status does not carry over, and a workload that has to be HIPAA eligible cannot depend on `web_fetch`.